**Q: Why does the Claude for Manufacturing setup walk through my export files one by one? A single table would be faster.**

The `onboarding` skill forbids a single table with "confirm or correct each line" because such a table gets one "looks fine," which confirms none of the files. Claude is told to ask per file instead, like this: *"`mes_downtime.csv` looks like downtime events from the MES — asset, start, end, minutes, reason code. Is that right?"* A file's identity is recorded only after that file is confirmed. The others remain inferred, are marked unconfirmed, and go on the gaps list. There is a shortcut: if you ask to confirm the remainder in one go, Claude shows the remaining list and accepts your yes, since you have now seen it.